**Q: I'd like to try moving a Claude Design project to Claude, and if I don't like it, just go back to editing at claude.ai/design. Can I do that?**

There's no going back. Once a project moves from standalone Claude Design to Claude, the standalone copy turns read-only for everyone, and that can't be undone.

Your chats and comments don't travel with the project. They remain in the read-only copy, where you can read them until the standalone version closes on December 14, 2026. Downloads leave them out, so save what you need from them before then. Most sharing carries over to the new artifact in Claude. Before you confirm, the move review shows what will work differently and what stays behind, so read it first.